Blank reasoning in a log is normal output, not a fault, when a Go service calls Opus 4.7+, Sonnet 5+, Fable 5/5.1/5.2 or Mythos 5/5.1/5.2 through the Claude API. These models leave out thinking text by default, which makes the `Thinking` string of each `anthropic.ThinkingBlock` (the content block for Claude's reasoning) empty. To receive the text with the Anthropic Go SDK, build the adaptive thinking config with `anthropic.ThinkingConfigAdaptiveDisplaySummarized`:

```go
adaptive := anthropic.ThinkingConfigAdaptiveParam{Display: anthropic.ThinkingConfigAdaptiveDisplaySummarized}
thinking := anthropic.ThinkingConfigParamUnion{OfAdaptive: &adaptive}
```